**Q: I've been timing my whole Claude call, but what I care about is how long until text starts appearing. How do I measure that in Python?**

That number is time-to-first-token (TTFT), and you can measure it by streaming. The Claude Cookbook's speculative prompt caching example (May 15, 2025) uses the Anthropic Python SDK's `AsyncAnthropic` client: it opens `client.messages.stream(...)`, iterates `stream.text_stream`, and records the elapsed time at the first chunk that isn't blank.

```python
start_time = time.time()
first_token_time = None
async with client.messages.stream(
    messages=[full_message],
    model="claude-sonnet-5-5",
    max_tokens=4096,
) as stream:
    async for text in stream.text_stream:
        if first_token_time is None and text.strip():
            first_token_time = time.time() - start_time
            break
```

`full_message` is the user message being sent. The `text.strip()` check skips empty or whitespace-only chunks. Afterward, `await stream.get_final_message()` retrieves the full response.